Picture an agent in self-hosted Claude Managed Agents that reaches `https://mcp.example.com/tickets` with tokens from workload authorization grants, the beta feature that trades a signed JWT for an OAuth access token. After a rollback that includes a restore, its sessions could be calling the same MCP server using some other credential or none. That happens because a restore can remove the vault credential of type `wag` that was set up for that server.